One email setting of a self-hosted Claude Managed Agents server can be supplied only through the environment: the SMTP password that goes with `mail.username`. The settings file doesn't hold it, and there is no default value. Docker Compose takes it from `.env`. On Kubernetes it goes in the `cma-server-keys` Secret, or in the Secret named by `server.secretName` if that is set. The variable is `CMA_MAIL__PASSWORD`, and the setting it represents is `mail.password`.